A `stop_reason` dispatcher inspects the field on each Claude Messages API response that says why generation stopped, then calls a handler for that value. Checking it every time is a recommended practice. In this Python version, the `handle_*` functions are the application's own, and the last branch treats unlisted values as complete, so structured outputs or strict tools need an added `schema_enforcement_failed` case.

```python
def handle_response(response):
    match response.stop_reason:
        case "tool_use":
            return handle_tool_use(response)
        case "max_tokens":
            return handle_truncation(response)
        case "model_context_window_exceeded":
            return handle_context_limit(response)
        case "pause_turn":
            return handle_pause(response)
        case "refusal":
            return handle_refusal(response)
        case _:
            return next(
                (block.text for block in response.content if block.type == "text"),
                "",
            )
```